**Q: The deployment budget has a `currency` field in Terraform, so I assume it could hold any ISO code, like euros or pounds. True?**

Not at present. In the `anthropic_beta_deployments` data source of the Anthropic Terraform provider, `budget.limit.max_list_cost.currency` is an uppercase ISO-4217 currency code, but `USD` is the only currency currently supported and the only available value. The accepted set is closed, and it grows only when a new currency is priced. The field sits beside `amount` in `max_list_cost`, the maximum list cost that a session created from the Claude Managed Agents deployment may accrue. That `amount` is in minor units, so with `USD` it is in cents.